Stored data is what a customer-managed encryption key (CMEK) encrypts, and that limits where the key can go on Claude Platform. A workspace with Standard data retention (30 days) qualifies. So does one that uses the beta Enterprise Frontier Safeguards (EFS). A workspace in which Anthropic stores neither prompts nor responses does not qualify, and that describes legacy zero data retention (Legacy ZDR).